**I've heard that most of Anthropic's C# SDK is machine-generated, so any fix I write by hand gets wiped the next time the generator runs. Is that right?**

Only the first half. Most of the Anthropic SDK for C# (repository anthropics/anthropic-sdk-csharp) is indeed generated code, meaning a generator produces it. Hand edits are not discarded, though: CONTRIBUTING.md says that modifications to the code are persisted between generations. The guide does attach a warning. A manual patch and a change coming from the generator can collide, and the result may be a merge conflict between the two. Your fix survives regeneration, but it may end up in a conflict with later generator output.